A gateway can list a Claude model in its `/v1/models` response, and developers may still not find it when they run `/model` in Claude Code. One possible cause lies in managed settings rather than in the gateway: discovery leaves out every returned model that the managed configuration doesn't permit. An administrator tracing such a gap should check the setting that controls this, which is `availableModels`.